**Where does a message thread actually live? I pictured it saved in a database until I delete it.**

That picture doesn't match Message Threads (beta) on the Claude Messages API. The API keeps a thread in memory, encrypted under a key that the server manages, and never writes it to durable storage. Deletion is automatic and happens no more than 1 hour after the thread's last use. There is no API for deleting, listing or reading one yourself.

The hour is an upper bound on retention, and the usable life is shorter: a thread expires 5 minutes after its last request, with each stored response restarting that clock. Keep your own copy of the conversation so you can replay it when the thread is gone.